An hourly incident recap, a daily health summary, a morning incident digest, a Monday on-call handoff and incident response are sample threads and routines for a team that puts Claude in its Slack alert channels. Such a setup might use #alerts-ci, #deploy-watch, #support-escalations or #on-call, with connectors for PagerDuty, incident.io, Sentry, Datadog, Grafana, dbt, GitHub, GitLab, Linear and Jira. These examples belong to the "Claude on call" use case in the Claude Tag guide for startups, which Anthropic published on November 13, 2026.